A freelance course author is writing a short cheat sheet for her editing assistant. The two of them plan to have Claude analyze tutorial recordings, and she needs the exact commands that come with the video plugin they chose, spelled correctly so the assistant can type them.

Their plugin is LetMeWatch, listed in the Claude marketplace, which extracts key frames from video using scene detection so that Claude can analyze the content. It includes three slash commands, meaning commands that begin with a forward slash:

```
/video
/video-dir
/video-last
```

Each name starts with `/video`, and two of them add a hyphenated suffix, `-dir` or `-last`. The marketplace listing shows the three commands under "What's included," alongside the plugin's skill, which is named letmewatch.